A technology journalist is drafting a piece on how much software at AI labs is still written without machine help. She needs a dated, attributable number from one of the labs about its own engineers.

Anthropic published one in its January 29, 2026 post "Understand Claude Code's impact with contribution metrics." It wrote: "Across teams, 70–90% of code is now being written with Claude Code assistance." The teams in question are Anthropic's own, which the company says use Claude Code extensively.

To cite this accurately, the journalist should give the range of 70–90% and not a single value, attribute it to Anthropic, and date it to January 2026. She should also keep the wording "with Claude Code assistance," since the claim concerns code written with the tool's help.